**Code review: round artifacts for a hill-climbing loop**

This review covers how a `/claude-api hillclimb` loop, which iterates on a Claude-powered app against a fixed eval, saved its third round. The round edited a system prompt, and the loop was working on a temporary copy kept under `.claude/hillclimb/`. The round directory held one file:

```
v3/change.patch    (hunks point at the copy under .claude/hillclimb/)
```

**Patch paths: change requested.** `change.patch` is the round's record of what changed, and the full report viewer renders it in the diff drawer that opens when a variant row in Summary is clicked. Hunks that reference a scratch copy cannot be applied to the repository. Cut the patch against the real source paths. Since this loop works on a temporary copy, diff the original file.

**Revertability: note.** The edit belongs in the actual codebase files, with the saved diff serving as the clean way to undo it. If a later round adds a file with no prior version, diff it against `/dev/null`.

**Missing snapshot: change requested.** Store the whole post-change system prompt in `v3/`, as a skill file would be stored at `v3/skill.md`. Without it, inspecting this round means replaying patches.

**Prompt content: change requested.** One hunk adds the line "Be careful and think step by step." That is advice with no operational content, and the de-fluff pass should have removed it before the edit, together with any platitude or restated default behavior. Run that pass in every round, because sentences like this each look reasonable and pile up over time.